Counting workers, the developer of an open-source dependency auditor gets nervous. Her guard code tallies every thread in the session and warns at 24, and a large batch job trips it again and again.

The guard is counting threads that it should skip. A multiagent session in Claude Managed Agents (beta, `managed-agents-2026-04-01`) has a limit of 25 child threads, but threads created for a workflow run don't count toward it. A workflow run is the job an agent starts through dynamic workflows for work with many pieces.

Run threads are recognizable by a non-null `workflow_run_id`, so the guard can leave them out of its tally. Runs are still bounded by a thread limit of their own: a run that goes over it ends with `result.type: "error"` and `result.error.type` `thread_limit_error` on `workflow_run.status_ended`.